**Q: Our managed settings have `allowUnsandboxedCommands: false`. Surely that means Claude Code asks before turning on a mod that Claude wrote?**

Not in every permission mode. As of Claude Code 2.1.321 (November 9, 2026), mods that Claude writes turn on without asking in auto mode and in bypass mode. The release stated that this holds even with managed `allowUnsandboxedCommands: false` or `allowManagedDomainsOnly`, so neither managed setting brings a prompt back in those two modes. The same release went the other way for `dontAsk` mode: there, mods that Claude writes do not load at all.